# Who gets the task-tracking tools in Claude Code: subagents and teammates

Claude Code's task-tracking tools are `TaskCreate`, `TaskGet`, `TaskUpdate` and `TaskList`, or `TodoWrite` in their place when `CLAUDE_CODE_ENABLE_TASKS=0` is set. They are on by default with Opus 4.7, Sonnet 4.6, Haiku 4.5 or an earlier model, and in background or cloud sessions on any model. Everywhere else you opt in. When a session delegates work, the kind of helper decides whether the tools come along.

**Subagents.** A subagent is a helper that Claude spawns with its own context window. It has the task-tracking tools only when the main session has them.

**In-process teammates.** An agent team teammate that runs in-process follows the session too. If the session has the tools, so does the teammate.

**Split-pane teammates.** A split-pane teammate is a separate Claude Code process. It inherits the session's `--tools` list and its deny rules, but not `--allowedTools`. Four cases follow:

- With no `--tools` list, no deny rule, and `CLAUDE_CODE_ENABLE_TODO_TOOLS` unset for the teammate, it gets whichever task-tracking tools its own model has by default.
- When `--tools` names the task-tracking tools, the teammate has them on any model.
- A task-tracking tool left out of `--tools`, or named in a deny rule, is missing for the teammate.
- Exporting `CLAUDE_CODE_ENABLE_TODO_TOOLS` in your shell doesn't reach the teammate, because Claude Code doesn't pass the variable on.

To set the variable for a split-pane teammate as well, supply it through `--settings` when the session starts:

```bash
claude --settings '{"env":{"CLAUDE_CODE_ENABLE_TODO_TOOLS":"1"}}'
```